**New to streaming with Claude here. I keep seeing events about a "content block" starting and stopping. What are those telling me?**

A content block is a piece of Claude's message that contains text, tool use, or other content. In a Claude API stream, two events mark its boundaries. ContentBlockStart tells you that a new block is beginning, and ContentBlockStop tells you that the current block has been completed. The chunks of generated text come between them as ContentBlockDelta events. Keep in mind that ContentBlockStart doesn't always mean text is coming, because the new block may hold tool use or other content instead.